A real-estate agency tags each generated neighborhood guide with a note when a backup model wrote it. The Java service tags correctly, but the PHP service sometimes shows no sign of a switch. Both make non-streaming Claude calls.

The client-side refusal fallback middleware (beta) marks switches in the returned message. That message starts with one `fallback` block per handover from a declining model to the next one, and its `usage` describes the last request only. The Java service can count those leading blocks.

PHP's `RefusalFallbackMiddleware` behaves differently. It adds a `fallback` block only for a retry that carried a credit token, the token that a refusal can include, and for such a retry it also fills `usage.iterations`. A PHP retry without a token leaves no block. To record every switch there, the agency can use PHP's `onFallback` option, which is called before each retry.